**Q: Switched my TypeScript Agent SDK imports to `/core` and now `getSessionMessages` is missing. Which version adds it?**

This is an exclusion rather than a version gap. The `@anthropic-ai/claude-agent-sdk/core` entry, intended for apps that bundle the TypeScript Agent SDK with their own dependencies, leaves out some exports. The `getSessionMessages()` function is one, and the `InMemorySessionStore` class is another.

When you need an export that `/core` excludes, use the root entry:

```typescript
import { query, getSessionMessages } from "@anthropic-ai/claude-agent-sdk";
```

Move all of the process's SDK imports back to the root, not only this one. The root and `/core` are separate bundles, and loading both in one process gives you two copies of the Agent SDK's classes and state.